**Q: I'm new to skills and not sure how to phrase things. What kind of request is Anthropic's clinical trial protocol skill supposed to respond to?**

The clinical-trial-protocol-skill, from Anthropic's life-sciences repository, lists its intended triggers in its description. It should be used when a user says "Create a clinical trial protocol", "Generate protocol for [device/drug]", "Help me design a clinical study" or "Research similar trials for [intervention]". The bracketed parts stand for your own device, drug or intervention. The description names one more situation: developing FDA submission documentation for investigational products. The triggers therefore cover both requests to write a protocol for a medical device or drug and requests to research comparable trials for an intervention.